**Which ID goes where: a note on identifiers in a Claude Managed Agents client**

Client code for a Managed Agents session passes identifiers from one call to another. Two of these hand-offs behave in opposite ways: one ID changes, and the other has to be echoed back. The snippets use the TypeScript SDK.

**File IDs change on mount.** The `id` from `client.beta.files.upload({ file })` is what `client.beta.sessions.create` takes, in a resource such as `{ type: 'file', file_id: uploaded.id, mount_path: '/data.csv' }`, where the path must be absolute. The session reports a different value afterwards, because creating it produces a session-scoped copy:

```ts
session.resources[0].file_id !== uploaded.id // true
```

A lookup table keyed on `uploaded.id` will therefore not match the `file_id` on the session's resource.

**Tool call IDs are echoed.** A custom tool is one that your orchestrator, the process reading the SSE stream, executes with its own credentials, so the container never sees the key. The agent asks for the call with an `agent.custom_tool_use` event, and the `id` of that event becomes the `custom_tool_use_id` of the reply:

```ts
if (event.type === 'agent.custom_tool_use' && event.name === 'linear_graphql' && event.evaluated_permission === 'allow') {
  const result = await linear.request(event.input.query, event.input.vars)
  await client.beta.sessions.events.send(session.id, {
    events: [{
      type: 'user.custom_tool_result',
      custom_tool_use_id: event.id,
      content: [{ type: 'text', text: JSON.stringify(result) }],
    }],
  })
}
```

Here `linear` is a client that holds the host's key. `event.name` selects the tool, `event.input` supplies the arguments, and the permission check restricts execution to `allow`; `ask` and `deny` take different handling.